Fine-grained tool streaming is available on three offerings on Amazon's cloud: Amazon Bedrock, Amazon Bedrock (bedrock-runtime), and Claude Platform on AWS. On each of them it is used through the Messages API and covers all Claude models. The feature passes a tool's input to the client as Claude produces it, leaving out the server-side buffering and JSON validation of standard streaming.